Choosing where to put a cache marker in a Claude API request means ruling out a few positions first. A text block with nothing in it is never cacheable. A nested piece such as a citation is not a valid direct target, and the right target is the enclosing top-level block. A thinking block does not take direct caching either, and it enters the cache only with other content from earlier assistant turns. These three cases are the limits on what `cache_control`, the prompt caching parameter, can cache directly.